**Messaging a Claude Code cloud session from a different computer**

You might start a Claude Code cloud session on a desktop and later want to send it a message from a laptop. No local session state travels with a follow-up, and identity comes from your Anthropic account credentials, so the second computer only has to be logged in through `claude auth login`. Where the session is hosted makes no difference either. From the laptop, the command to use is `-p` together with `--cloud`:

```bash
claude -p "Run the tests again" --cloud <session-id>
```